While tidying her setup, an analyst named Grace listed her Claude Code add-ons and found two she had never installed on this computer. Both had names ending in `@synced`, and she wanted to know where they came from and whether she could switch them off.

Those are plugins synced from her claude.ai account: ones she turned on for the account, or ones her organization turned on for its members. They appear in the `/plugin` panel inside a session, and `claude plugin list` shows them under the ID `<name>@synced`:

```bash
claude plugin list
```

Grace can turn a synced plugin off at her own scope, with one exception. If her organization requires the plugin, she can't turn it off. So she can disable a synced plugin she has no use for, while any required one stays on.